Lucía plans conferences at an agency on the Claude Team plan. She needs a budget whose totals pull from several tabs, plus a space where colleagues can map out session ideas together. So far she has been retyping Claude's answers into other programs.

Two templates for Claude artifacts (work that opens beside the chat for editing and sharing) cover these needs. Sheets makes spreadsheets that Claude builds with you, with formulas across tabs, and you and Claude edit the same cells. Whiteboards gives a shared board for thinking through ideas with Claude and your team.

Both Sheets and Whiteboards are in beta on Pro, Max, Ultra, Team, and Enterprise plans. On Team plans they are on by default, so Lucía can pick either in the Artifacts tab. On Enterprise plans they stay off until an owner turns them on.